A travel agency's itinerary agents run on self-hosted Claude Managed Agents on Kubernetes. With clients already stopped for a rollback, the on-call developer needs to know what to shut down, and in which order, before redeploying the old release.

The dispatcher, which manages sandboxes, goes first, followed by the sandbox pods. These commands run once per environment, with that environment's namespace after `-n`:

```bash
kubectl -n cma scale deployment cma-dispatcher --replicas=0
kubectl -n cma wait --for=delete pod -l anthropic.com/role=dispatcher \
  --field-selector=status.phase=Running --timeout=2m
kubectl -n cma delete pod -l anthropic.com/role=sandbox
```

The servers stop next, with `$server` holding the name of the server's Deployment:

```bash
kubectl -n cma-server scale deployment/$server --replicas=0
kubectl -n cma-server wait --for=delete pod -l anthropic.com/role=server --timeout=90s
```

Deploying the old server chart follows these steps.